**Q: When a Managed Agents workflow run stops mid-phase, do I have to close that phase myself in my timeline view?**

**A:** No, the server sends the closing event. Claude Managed Agents (beta) guarantees that every phase of a dynamic workflow run that starts also ends. A phase still open when the run ends gets its `workflow_run.phase_ended` event before the run's `workflow_run.status_ended`.

Archiving changes where you find those events. After the session is archived, neither the `workflow_run.phase_ended` nor the `workflow_run.status_ended` event arrives on the stream, so a timeline fed only by the stream would show the phase as open. In that case, list the session's events and read both from there.